# Decision guide: Vertex AI sign-in settings for Claude Desktop

These choices follow from Claude Desktop v1.40609.0 (2026-08-27). The forms it deprecated were accepted until October 7, 2026, 12:00 PM Pacific Time.

**Do users sign in with Google?** Set `inferenceCredentialKind` to `"interactive"`, a value that the release began accepting for Vertex AI. It replaced the Vertex value `"oauth"`. After the cut-off, `oauth` is reported as invalid, and the app derives the credential kind from whichever credential fields are present.

**Do users sign in through Workforce Identity?** Set the kind to `"workforce"`. Pairing `"interactive"` with `inferenceVertexWorkforceAudience` was deprecated. If Google sign-in was the intent, remove the audience instead. After the cut-off the audience stops implying Workforce Identity, so `interactive` requires `inferenceVertexOAuthClientId`, and inference does not start without it.

**How do the project keys reach the device?** A bootstrap URL is an address that serves configuration to the app. For `inferenceVertexProjectId` and `inferenceVertexWorkforceUserProject`, the origin of that URL decides whether a prompt appears:

| Bootstrap URL | Consent prompt |
| - | - |
| Configured by the user | Yes (`consentRequired`) |
| Set by device management | Never |
| Covered by `trustBootstrapDelivery: true` | Never |

Either way, both values must match the Google Cloud project format, `^[a-z0-9][a-z0-9.:-]*$`.

**Which trust key suppresses the prompt?** Use `trustBootstrapDelivery`. The older name, `trustBootstrapLocalExec`, was deprecated in the same release. With the old name left in place after the cut-off, the key reads `false` and each user is asked to consent to bootstrap-delivered values.